**Q: Three scripts in our pipeline ask Claude different questions about one product manual, and each script attaches the whole manual again. Can they share a single stored copy?**

Yes. The Files API on the Claude API exists for this create-once, use-many-times pattern. You upload the manual one time to Anthropic's secure storage, and the upload returns a unique identifier for it, the `file_id`. From then on, each script's Messages request names that ID instead of re-uploading the content. For a PDF, the reference goes in a `document` content block:

```json
{
  "type": "document",
  "source": {
    "type": "file",
    "file_id": "file_011CNha8iCJcU1wXNR6q4V8w"
  }
}
```

Save the ID somewhere that all three scripts can read it, and use API keys with access to the workspace that holds the file.